**Q: A labmate told me velocyto is the only way to produce the spliced and unspliced counts that veloVI needs. True?**

No, there is a second route. The veloVI reference in the scvi-tools skill, from the bio-research plugin in Anthropic's knowledge-work-plugins repository, gives kb-python (kallisto|bustools) as a faster alternative to velocyto. Where velocyto works from BAM files in Cell Ranger output, the kb-python command takes FASTQ reads and uses the `lamanno` workflow:

```bash
kb count \
    --workflow lamanno \
    -i index.idx \
    -g t2g.txt \
    -c1 spliced_t2c.txt \
    -c2 unspliced_t2c.txt \
    -x 10xv3 \
    -o output \
    R1.fastq.gz R2.fastq.gz
```

In this command, `-c1` receives the spliced file `spliced_t2c.txt`, `-c2` receives the unspliced file `unspliced_t2c.txt`, `-x` is set to `10xv3`, and `-o` is set to `output`.